Nadia, who runs a small data team, wants her Claude Code plugin to include one helper that inspects work and another that coordinates several steps, but she has never written instructions for such helpers. Anthropic's plugin-dev toolkit includes the agent-development skill, intended for creating autonomous agents, defining agent behavior, or implementing AI-assisted agent generation. It covers four system prompt design patterns: analysis, generation, validation and orchestration. Nadia can compare her two helpers against those patterns when writing their system prompts. If she prefers not to start from a blank page, the skill also covers AI-assisted agent generation using what the toolkit's README calls "Claude Code's proven prompt". Validation rules and best practices round out the material.